Getting an unresponsive Zoom Contact Center native service to answer involves fixing when things happen and what is paired with what. SDK init should run earlier in the app lifecycle, the item and channel pairing should be validated, and listeners should be in place before the call to `fetchUI`. The partner-built Zoom plugin for Claude gives this advice under "Native Service Not Responding" in the guide "Common Drift and Breaks".